# Enforcing servers and observing servers in Inference hooks

An AI security server is the HTTPS service that receives transcripts from Inference hooks, a Claude Enterprise feature, and returns a verdict before inference runs. Its uses fall into two families, depending on whether it ever says no.

An *enforcing* server denies some requests. The most widespread form is data loss prevention, or DLP: the transcript is handed to the organization's DLP scanner, and prompts with regulated or classified material are denied. Policy engines apply the organization's own rules instead. A rule might be a model allowlist, a restriction scoped to a project, or a working-hours control. A third form works on uploads, allowing or denying a file by its Microsoft Purview sensitivity labels (MIP labels) without **Send file content** turned on. It relies on file checks, which are in beta and leave some uploads uncovered.

An *observing* server does not set out to block. For real-time transcript archival, it saves each transcript on arrival and returns `allow` every time. Anthropic pushes the data to the server, which replaces polling the Compliance API. Prompt telemetry is similar in spirit: it measures how the organization uses Claude at the moment of use.

Both families work from the same input when they check prompts, so they share its gaps. A prompt frame, the payload of a prompt check, can carry an attachment's metadata and extracted text, but no raw file or image bytes. A scanner therefore cannot inspect a screenshot of a document through a prompt check, and an archive built from prompt frames will not contain the image. For documents, the transcript might include only the portions Claude reads as text.